**I've made plenty of self-signed CAs with a bare `openssl req -x509`. Why bother with `-addext` for the MCP tunnel one?**

A bare command depends on your distro's `openssl.cnf` defaults. Spelling the extensions out makes the CA satisfy the tunnel certificate requirements whatever those defaults are. When you provision MCP tunnels on Claude Platform (research preview) manually with Anthropic's Helm chart, generate it this way, using `openssl` 1.1.1 or later from a directory with a `data/` folder:

```bash
openssl req -x509 -newkey rsa:2048 -nodes \
  -keyout data/ca.key -out data/ca.crt \
  -days 3650 -subj "/CN=mcp-tunnel-ca" \
  -addext "basicConstraints=critical,CA:TRUE" \
  -addext "keyUsage=critical,keyCertSign,cRLSign" \
  -addext "subjectKeyIdentifier=hash"
```

The result is a 2048-bit RSA key in `data/ca.key` and a certificate in `data/ca.crt` valid for 3650 days.